**A broad allow rule no longer waves commands through**

To keep long jobs moving, Lucía's platform team had written a catch-all rule that let any script under a developer's home folder run. It lived in the team's managed settings. After a Claude Desktop update, those scripts in Code were no longer passing on the strength of that rule.

The team was using Auto mode, the permission mode in which a safety check decides on actions. Claude Desktop v6.6395.0 (2026-11-17) changed Auto mode in Code to ignore some wildcard shell allow rules, in managed settings too. Examples are rules that name no program and rules that start with `$HOME`. Lucía's rule started with `$HOME`.

An ignored rule doesn't mean a blocked command. Auto mode's safety check then decides those commands. Lucía should review the team's wildcard rules and expect that placing one in managed settings doesn't exempt it.